**Availability sheet: thinking across tool calls on Claude Platform**

*What it covers.* Anthropic's tutorial "Build an agent that thinks across tool calls" produces a small inventory agent. The agent looks up records with one tool, `get_record`, to answer stock questions for a shop. It reasons between lookups and keeps its reasoning from one turn to the next. Building it takes an SDK for your language plus a Claude API credential.

*Status by platform.*

| Platform | Status |
|---|---|
| Claude API | stable |
| Amazon Bedrock | stable |
| Amazon Bedrock (bedrock-runtime) | stable |
| Claude Platform on AWS | stable |
| Claude Models on Google Cloud (Anthropic managed) | stable |
| Claude Models on Google Cloud (Google managed) | stable |
| Microsoft Foundry | stable |

*Data retention.* The feature is eligible for zero data retention (ZDR). One exception comes with that eligibility: restrictions apply to Covered Models.

*Supported model IDs, grouped by family.*

- Fable: `claude-fable-5-2`, `claude-fable-5-1`, `claude-fable-5`
- Mythos: `claude-mythos-5-2`, `claude-mythos-5-1`, `claude-mythos-5`, `claude-mythos-preview`
- Opus: `claude-opus-5-6`, `claude-opus-5-5`, `claude-opus-5`, `claude-opus-4-8`, `claude-opus-4-7`, `claude-opus-4-6`, `claude-opus-4-5-20251101`
- Sonnet: `claude-sonnet-5-6`, `claude-sonnet-5-5`, `claude-sonnet-5`, `claude-sonnet-4-6`
- Haiku: `claude-haiku-5-5`, `claude-haiku-4-5-20251001`

The list has twenty IDs. Two of them, `claude-opus-4-5-20251101` and `claude-haiku-4-5-20251001`, end in a date suffix. The tutorial's Python code sends its requests to `claude-opus-5-6`.